REVIEW.md in anthropics/terraform-provider-anthropic has two allowed cases of change that are not blocking: an error moved from apply to plan, and a break that comes with a state migration. For either one, the reviewer files no finding for the change itself. The reviewer leaves a note that does not block, saying which case it is, what the pull request shows for each condition, and which findings of CI's `breaking-changes` job it accounts for.